**Design note: what is shared and what is isolated in a Managed Agents multiagent session**

A multiagent session in Claude Managed Agents (beta) has one shared environment and many separate conversations.

*Shared.* The sandbox, the filesystem, and the vault credentials are common to every agent in the session.

*Isolated.* Each agent runs in its own session thread, which is a context-isolated event stream with a conversation history of its own. Two agents can work against the same filesystem while their contexts stay apart.

*Where threads come from.* The agent that the session runs reports its activity in the primary thread, which is the same thing as the session-level event stream. Other threads appear at runtime, when that agent delegates a task to a subagent. A workflow run, the background execution of a program that the agent writes to orchestrate many agents, creates threads as well.

*How long context lasts.* The thread of a subagent is persistent. If the session's agent asked a reviewer subagent about a file earlier, it can message that reviewer again, and the reviewer still has everything from its previous turns.

*Which configuration applies.* A session can be created with agent configuration overrides. These reach the agent that the session runs, along with its copies, which are allowed by a `{"type": "self"}` entry in a `predefined_agents` list. Agents listed by ID are untouched by the overrides. The `predefined_agents` lists sit under `subagents` and `workflows` in a `multiagent` block of type `multiagent_20261001`, which Amazon Bedrock does not support. A `self` copy shares the overrides, yet it keeps a separate conversation history like any other agent.